For a farm-sensor dashboard, a Python developer has begun writing a helper that builds the endpoint URL and reads AWS keys from a file, so that she can start agents on Amazon Bedrock. Her network colleague also asks which address the service will be calling.

The Python SDK already handles both jobs for Claude Managed Agents on Amazon Bedrock, which is in beta. She creates the client with no arguments:

```python
from anthropic import AnthropicBedrock

client = AnthropicBedrock()
```

`AnthropicBedrock` directs Claude Managed Agents requests to `https://bedrock.{region}.amazonaws.com/anthropic`, which answers her colleague's question. It locates credentials through the default AWS credential chain, so the key-reading helper can go.

Before running it, she sets `AWS_REGION` to a region where Claude Managed Agents is available, provides an IAM role's credentials, and unsets `AWS_BEARER_TOKEN_BEDROCK`.